On the last day of the month, a staff accountant at a payments startup wants a quick sign of whether the crypto books are in order before digging into details.

For a month-end close in TRES Finance, the tres-report-advisor skill in the TRES Finance plugin for Claude Code starts with Ledger Reconciliation (`RECONCILIATION_LEDGER`), the full on-chain versus book reconciliation. Its Summary tab gives a one-glance pass/fail, which is the quick sign the accountant is after.

The skill adjusts for two cases. If the user only needs quantity movement and not the on-chain comparison, Asset Roll Forward (`ASSET_ROLL_FORWARD`) is simpler. If the user needs cost basis movement, Cost Basis Roll Forward (`COST_BASIS_ROLL_FORWARD`) is added, which shows cost basis from opening to closing.